An `ask` tool call in Claude Managed Agents (beta) is one whose `evaluated_permission` is `"ask"`, so it waits for a `user.tool_confirmation` event. The TypeScript reference custom tool loop accepts the first such event processed, from any sender. When API keys, Claude API access tokens or a self-hosted worker's cloud credentials can't be kept out of a script's reach, that script could send the approval for its own call. In that situation, record your user's answer before you send it, and run the `ask` call only if your record allows it.